Teams at a translation software company span every time zone, so Claude Code is never idle. The engineer who exports usage has been hunting for a quiet hour, afraid that rows will move between pages during a long download.

No quiet hour is needed. The Claude Code Analytics API, an Admin API endpoint, uses cursor-based pagination intended for organizations with large numbers of users. The cursor, an opaque token returned in `next_page` and sent back as `page`, encodes the position of the last record, which keeps paging stable while new data arrives. Each pagination session also holds a consistent data boundary, so records are neither missed nor duplicated.

She can follow `next_page` until `has_more` is `false` at whatever hour suits the scheduler. To keep pagination consistent, responses include only data older than 1 hour.